An 80/20 split, favoring semantic search over BM25 keyword search, is the default balance for hybrid retrieval in the Claude Cookbook's contextual retrieval guide published September 13, 2024. The split is only a starting point, and experimenting with it shifts results between semantic understanding and keyword precision for a given dataset. Those weights feed Reciprocal Rank Fusion, a method for merging ranked lists, applied to 150 candidates from each search method before the best k are kept. The Python function implementing this sequence is `retrieve_advanced`.